A consultant preparing a talk on corporate AI wants a quotation from a pharmaceutical executive who thinks question-and-answer tools are not the main opportunity. He needs the exact words and the speaker's title.

Greg Meyers, EVP and Chief Digital and Technology Officer of Bristol Myers Squibb (BMS), supplies one in Anthropic's case study "Speeding up new medicine discovery." He said: “Most enterprise AI stops at the chatbot. The real prize is the untapped value still trapped behind decades of data silos… Anthropic’s Claude gives us the agentic capabilities, pace of innovation, and security necessary to connect our systems.” The view is Meyers's own, given on behalf of a company that selected Claude Enterprise as its company-wide AI platform in May 2026. The consultant should keep the ellipsis, which appears in the published quotation.